**I thought only a plugin's description text was under our key. Wrong?**

*I'm documenting the Plugins API for my team in Claude Enterprise. My draft says our customer-managed encryption key covers "the description." A colleague says that's too narrow.*

Your colleague is right. In an organization that uses a customer-managed encryption key, the key encrypts two parts of each plugin version. One is the version's files. The other is a set of five fields: `display_name`, `description`, `manifest_version`, `release_notes`, and `components`.

The two parts behave differently when the key is unavailable. Downloading the files fails with `400` and `cmek_key_disabled` or `cmek_key_network_blocked`. The five fields are returned as `null` in reads and lists that normally still succeed, with the other fields returned as usual.